# Comparison: patched versus outstanding fixes in the Long-Horizon Coding Agent Demo

`LEARNINGS.md`, the deployment record in Anthropic's archived repository `anthropics/riv2025-long-horizon-coding-agent-demo`, lists code changes required for new forks. Some problems had already received a patch in `bedrock_entrypoint.py`, while others still needed a change to the CDK infrastructure stack in `infrastructure/lib/claude-code-stack.ts`.

| Problem | State recorded | Further change proposed |
|---|---|---|
| `PROJECT_ROOT` was not set in the subprocess environment | `env['PROJECT_ROOT'] = '/app'` was applied to `bedrock_entrypoint.py` | Make it the default behavior in `claude_code.py` |
| A stale `agent_state.json` on the EFS volume survived `make reset` | `bedrock_entrypoint.py` was changed to delete state files before the subprocess starts | Let `make reset` optionally delete `generated-app/` on EFS, or document that it does not fully clean EFS |
| The stack gives the AgentCore execution role no ECR (container registry) read permissions | Every new deployment needs a manual inline policy | Add an `iam.Policy` named `AgentCoreECRPolicy` |
| `AgentCoreBedrockInvokePolicy` uses `anthropic.*` | The pattern misses cross-region inference profiles, `us.anthropic.*` | Fix it in the CDK stack so no manual patching is needed |

The two patched items still had follow-up work. For `PROJECT_ROOT`, the document calls the `claude_code.py` change the root fix, because `bedrock_entrypoint.py` should not have to set the variable explicitly. For EFS, it sketches a `reset-efs` target that calls `aws ecs run-task` to run `rm -rf /app/workspace/agent-runtime/generated-app` in a container that mounts the volume.

The proposed `AgentCoreECRPolicy` would sit within the `agentCoreRoleName` block, attach to `agentCoreRole`, and allow `ecr:GetAuthorizationToken`, `ecr:BatchGetImage` and `ecr:GetDownloadUrlForLayer` on resources `['*']`.